Some requests fall outside what Superclock, the iPhone alarm plugin for Claude, is able to do. Reading a person's contacts, Health data, calendar or texts is among them, and so is choosing which apps count toward a limit on time in apps. So that an assistant admits these gaps rather than pretending to comply, the plugin includes a skill called `superclock-cannot-do`.